# Questions and answers: reading `inference_data_privacy` errors from Create Workspace

These answers cover the Claude API's Create Workspace endpoint, `POST /v1/organizations/workspaces`. Its `inference_data_privacy` field sets whether Anthropic's human review applies and where retained inference data and transcript copies go. Sending the field requires `efs-2026-10-01` in the `anthropic-beta` header. External Storage refers to the organization's own storage.

**I disabled human review and got `transcripts_storage_required`. Why do transcripts matter?**
Once `inference_data_privacy.human_review` is disabled, your organization reviews its own flagged requests. For the Workspace in question, those requests can reach you only through External Storage set on `inference_data_privacy.transcripts_storage`. The endpoint answers with this HTTP 400 code when review would be off and that setting isn't External Storage.

**Did anything change when I received `human_review_not_available`?**
No. This 400 means human review can't be set the way you asked on this Workspace, and the request had no effect. The alternative is spelled out in the error's `message`.

**How do I learn which setting `storage_not_attachable` is about?**
Read `field`. It names the setting to which the External Storage can't be attached, while `message` supplies the reason. The status is 400.

**Does a failed verification tell me what went wrong?**
It does. `storage_verification_failed` (400) carries `failed_checks`, a list of what to fix on the External Storage, and the request leaves everything as it was.

**All of these are 400. Where do I see which one I have?**
In the response body, under `error.details.error_code`. The endpoint can also return the general HTTP errors that apply to any method.